**Where does Python 3.9 hide when I move to `anthropic` 1.x?**

*I bumped `requires-python` in `pyproject.toml` ahead of upgrading the `anthropic` Python SDK from 0.x to 1.x. Is that the only place?*

Probably not. Version 1.x of the SDK needs Python 3.10 or later, and a 3.9 floor can be declared in several files. Search for the strings `requires-python`, `python_requires`, `python-version`, `py39` and `3.9` in your dependency manifests, CI configuration, `tox.ini`, `noxfile.py`, `.python-version` and `Dockerfile`. A literal search with ripgrep works well:

```bash
rg -n -F "py39"
rg -n -F "3.9"
```

Leave virtualenvs, `.git`, build output and vendored code out of the search. Any environment still running 3.9 makes `pip` keep resolving the last 0.x release of `anthropic`.